**My Claude Code plugin is supposed to make Claude search first and only then open the config file. Is there some way to test the sequence, rather than just that both things happened?**

Yes, the `tool_order` grader in `claude plugin eval` checks sequence. It has two options, `before` and `after`. Each can be a plain tool name or an object of the form `{ tool, input_match }`, which narrows the match to particular calls:

```yaml
---
type: tool_order
before: Grep
after: { tool: Read, input_match: "config" }
---
```

Two conditions must hold for a pass. Both tools have to be called during the run, and the first matching `before` call has to come earlier than the first matching `after` call. Only those first matches are compared, and a run that skips either tool fails.